**Long MCP tool calls in Claude Code**

Two minutes is the point at which Claude Code, from version 2.1.212 onward, shifts a still-running MCP tool call into the background without being asked. The purpose is to keep the session usable while the call continues. Users who want another threshold, or who want the behavior turned off, set `CLAUDE_CODE_MCP_AUTO_BACKGROUND_MS`.